# Migration Notes: Turning an On-Demand Managed Agent into a Scheduled One

An inventory agent on Claude Managed Agents has been started by hand, and it should now fire weekly. A deployment is the resource that starts sessions on a schedule, and adopting one changes both setup and runtime code.

**Added to setup.** Write `deployments/inventory.md` and include it in the same `ant apply` command as the agent file. It refers to agent and environment files by path. This agent reuses an environment that already exists, so no environment file is written or passed (that would create another); the `env_...` ID goes in `environment_id`.

```sh
ant apply agents/inventory.md deployments/inventory.md
```

The frontmatter carries `schedule`, `async_tools` and the rest of the create body. For the kickoff, pick one form: a Markdown body, delivered as a `user.message`, or `initial_events` in the frontmatter with an empty body for an Outcome kickoff. Never supply both.

**Removed from runtime.** The session loop goes away, since no per-run kickoff remains to be sent.

**Added to runtime.**

1. A manual trigger, `POST /v1/deployments/{id}/run`, to test without waiting for the first firing. It also acts as the smoke test.
2. A fetch helper: take the newest `deployment_runs` entry, read its `session_id`, build the Console URL, and call `files.list(scope_id=session_id)` for artifacts.
3. Handling for paused tool calls. With no client streaming, a call whose `evaluated_permission` is `ask` would wait indefinitely. Register a `session.status_idled` webhook URL in Console; the handler lists the session's events and replies `user.tool_confirmation`, denying unless the user has set a rule. Async tools can mean the webhook never arrives, so add a timer that reads events of `running` sessions and answers every paused call a single time.

Deployments are newer than the rest of Managed Agents, so confirm that the installed CLI or SDK exposes them.